**Q: I just cloned claude-cookbooks to try the classification evaluation. I assume my first step is to initialize a Promptfoo project in that folder, right?**

No, you can skip that step. The `evaluation` directory of the classification guide already contains an initialized `promptfooconfig.yaml`, so there is no need to run `npx promptfoo@latest init`. That existing file orchestrates the whole evaluation in Promptfoo, the testing tool the cookbook uses. It defines the prompts to load, the providers (the language models that Promptfoo connects to), the tests, a transform that extracts the output to be checked from each response, and the path of the output file. To see how the evaluation is put together, start by reading `promptfooconfig.yaml`.